**Is it right that I can pay double to make Opus 5.5 respond faster?**

That's right. The option is called fast mode, and on the Claude Platform it is offered for Claude Opus 5.5 at 2x standard pricing. In return, Anthropic says you get up to 2.5x faster speeds.

Keep the "up to" in mind, since 2.5x is stated as an upper figure rather than a fixed gain. For reference, the standard Opus 5.5 rates are $4 per million input tokens and $20 per million output tokens, and fast mode is priced at twice the standard level.